**I want to change a Claude Tag bundle's name through the API. Do I have to resend the description and instructions so they don't get wiped?**

You don't. In the Claude Tag API, which is in beta for Claude Enterprise organizations, fields that you leave out of a bundle update keep their values. Send a `POST` to the bundle's URL, with its `id` saved as `BUNDLE_ID`, and include only the new name:

```bash
curl -X POST \
  "https://api.anthropic.com/v1/organizations/claude_tag/bundles/$BUNDLE_ID" \
  -H "content-type: application/json" \
  -H "x-api-key: $ANTHROPIC_API_KEY" \
  -H "anthropic-version: 2026-10-21" \
  -H "anthropic-beta: experimental-claude-tag-2026-10-21" \
  -d '{"display_name": "Support and billing tools"}'
```

The same request changes `description` and `instructions` when you put those fields in the body.